A page from `GET /v1/organizations/spend_limits/effective` can hold more than 20 rows even with default settings. The reason is that this Claude API endpoint, List Effective Spend Limits, paginates by member and never splits one member's period rows across two pages. Twenty is the default maximum number of members. To change it, set the `limit` query parameter to any value between 1 and 1000. The endpoint supports Claude Enterprise organizations, not Claude Console organizations.